After a rebrand, the operations team behind a meal-planning app wants to rename everything in AWS, including the bucket where Anthropic keeps retained data. They intend to change the name in the stack and redeploy.

On an established Enterprise Frontier Safeguards (EFS) storage stack, three CloudFormation parameters need to stay put: `BucketName`, `OrganizationId` and `UserProfileId`. A change to any one of them cuts off Anthropic's access to that bucket, so the team keeps the old name.

For ordinary updates, the procedure is to rerun the original `aws cloudformation deploy` command including its `--parameter-overrides` part. Any parameter omitted from the command holds on to its previous value, even when the template file contains a different one. To adjust how long review files last, for instance, the team adds `ReviewExpiryDays=<days>` to the overrides.